**When a cache point stores nothing**

A request to Claude on Amazon Bedrock that holds only "Hi there!" followed by a cache point (the `cachePoint` part that marks what to cache) leaves the cache empty. Repeat the greeting roughly 500 times and Claude's work is stored. The difference is size: the Claude with Amazon Bedrock course on Claude Academy states that content needs at least 1024 tokens. All messages and parts ahead of the marker are added together against this threshold, which is prompt caching's minimum content length.